**`ofAlwaysAllow(type)` and `of(type)` are removed in Java SDK v3**

`ofAlwaysAllow(type)` was a union overload in the Claude Java SDK that took a single-member enum. It is gone in v3 (Claude API version `2026-10-21`), and so is `of(type)` on the class itself. This happens to every class that has no required fields left once its one-value `type` is filled in by the builder. Create such an object with a builder that sets nothing:

```java
BetaManagedAgentsAlwaysAllowPolicy.builder().build()
```